# How to talk a problem through with Claude by voice

Typing is optional in a Claude chat: you can speak your message instead. Speaking works well when you want to get thoughts out of your head as fast as possible, or when you want to process your thinking aloud the way you might with a colleague. The steps below follow "Try speaking out loud," lesson 18 of the Claude Academy course AI Fluency for Scientists (beta), which takes about 5 minutes.

1. **Choose a problem.** Take a recent one from your work, or something you have been struggling with. It must be a topic that your sharing rules allow you to discuss, meaning the rules you set for which data you are willing to give an AI. Do not plan what you will say.
2. **Start dictation.** Open your course chat and click the microphone button. Your words are turned into text in the message box. If the button is nowhere to be found, ask Claude how to turn on dictation.
3. **Open with this request, spoken aloud:**

   > I want to talk through a problem I've been having. Play back what you're hearing, and give me a suggestion for the best way to move forward.

4. **Talk for two minutes.** Set a timer and keep going until it rings. Leave your thoughts untidied and say whatever comes to mind: why the problem matters, what you have already tried, what worries you.
5. **Send it.** Press Enter and read Claude's reply.

Read the playback carefully. Speech is messier than typing, so check what Claude did with what you said before acting on its suggestion.